A new head of engineering at a university finds a dozen old applications in one directory. He has to decide which deserves attention first, then learn how that one fits together.

The Code Modernization plugin for Claude Code has commands for each need. To compare the applications, `assess --portfolio <parent-dir>` surveys many systems and ranks them on one page. For a single system, identified by a short label `<name>`, `modernize-assess <name>` answers "what am I dealing with": it reports inventory, complexity, debt, security and a recommended pattern.

Structure comes from the next step. `modernize-map <name>` shows dependencies, data flow, entry points and business flows as an interactive map. He could rank the dozen first, assess the chosen application, and then map it.